**Any exceptions to "workspace API keys keep working after a user is removed" in a Claude organization?**

One: the Claude Code workspace. Every key in it is bound to the member who created it, so removing that member from the organization makes the key stop working.

Suppose Priya created a workspace API key in an ordinary workspace and another key in the Claude Code workspace. After she is removed from the organization, the first key still authenticates and the second one doesn't. The binding applies to each key in the Claude Code workspace, so before removing someone, find out what depends on the keys that person created there.